The production-ready agent stack, as laid out in Anthropic's article "Don't let infrastructure slow down your agent build," has seven pieces of infrastructure:

1. Backend access and capacity
2. A test case schema and data intake
3. An MCP gateway
4. An agent runtime
5. An observability platform
6. An evaluation harness
7. An agent release CI/CD pipeline

Security, governance and compliance requirements also apply. The article doesn't cover them in depth, saying that most enterprises settle them when they first adopt Claude, not when they build a particular agent.